Thinking block clearing takes the thinking blocks of earlier turns out of a Claude API conversation, and it serves as a control on spend because blocks that stay in the context are billed as input. Using it has two costs. Claude no longer has the reasoning that those blocks held, and the prompt cache misses starting from the first cleared block.